Summarizing a family's estate documents ahead of an annual review and assembling a year-end tax brief for a household are two requests shown as examples on the Claude marketplace. The first names a sample client, the Johnson family, and illustrates a use called Estate Brief. The second names the Martin household and illustrates Tax Brief. Both uses belong to the Financial Advisors plugin, whose listing supplies the prompts.